To put a newly compiled rule into service in the Claude Cookbook's Python content moderation notebook, merge it into a fresh document and check that document before using it. The rule comes from `compile_single_rule`, and the check is `validate_document`, which reports problems such as unknown fields, so an empty result means the ruleset passed. Both are helpers shipped with the notebook. The merged document is named `active_v2`.

```python
addition = compile_single_rule(
    "Sign-up bonus offers greater than $1000 must be flagged for review, "
    "and in New Jersey they are blocked outright.",
    active,
    schema,
    context_schema,
)
active_v2 = {
    "derived_fields": {**active["derived_fields"], **addition["derived_fields"]},
    "rules": active["rules"] + addition["rules"],
    "uncompilable": active.get("uncompilable", []),
}
assert not validate_document(active_v2, schema, context_schema)
```